Legacy ZDR is part of the single exception to the zero data retention (ZDR) status of Claude Managed Agents (beta). In general the product is not eligible for ZDR, and that includes sessions that mount GitHub repositories. Only self-hosted Managed Agents under Legacy ZDR are excepted. Sessions are stateful resources, and a session's transcript persists until you delete it.